**Worked example: from Amazon product text to Pinecone vectors**

Before Claude can answer shopping questions through retrieval-augmented generation (answering from records fetched out of a vector database), the records have to be loaded. The Claude Cookbook's February 2024 Python notebook on Pinecone does this with a sample Amazon products dataset of more than 10,000 product descriptions.

The data arrives as a JSONL file, `amazon-products.jsonl`. The notebook reads it line by line, skips any malformed line, and puts the rest in a pandas DataFrame named `df`. The `text` column is what gets embedded, that is, converted into vectors.

A small trial shows the shape of a Voyage AI call. `embed` accepts a list of strings and returns one vector per string in `result.embeddings`.

```python
import voyageai

vo = voyageai.Client(api_key=VOYAGE_API_KEY)
texts = ["Sample text 1", "Sample text 2"]
result = vo.embed(texts, model="voyage-2", input_type="document")
print(result.embeddings[0])  # vector for the first text
```

For the real data, descriptions are handled 100 at a time. Here is the first batch written out alone, where `index` is the connected Pinecone index:

```python
descriptions = df["text"].tolist()
batch_size = 100
i = 0
i_end = min(len(descriptions), i + batch_size)
descriptions_batch = descriptions[i:i_end]

res = vo.embed(descriptions_batch, model="voyage-2", input_type="document")
embeds = [record for record in res.embeddings]
ids_batch = [f"description_{idx}" for idx in range(i, i_end)]
metadata_batch = [{"description": description} for description in descriptions_batch]
to_upsert = list(zip(ids_batch, embeds, metadata_batch, strict=False))
index.upsert(vectors=to_upsert)
```

This batch produces IDs `description_0` through `description_99`. Each upserted item has three parts: a unique ID, its embedding and a metadata dictionary that keeps the original description. Stored descriptions use `input_type="document"`.